`model`, at the top level of a response, holds the author of the returned message under server-side fallback, the Claude API beta that passes refused requests to another model. It can differ from the model you requested. When claude-fable-5 refuses and claude-opus-4-8 answers, these fields come back:

```json
{
  "model": "claude-opus-4-8",
  "stop_reason": "end_turn",
  "stop_details": null
}
```

The stop fields describe the completed answer, so the earlier refusal does not show in them.